Hannah's debugging client recorded prompts and replies in her traces until she tagged each chat with an ID. Her change passed only the new key, `with_options(open_telemetry={"conversation_id": ...})`, and the content setting she had configured earlier no longer applied.

In the Anthropic Python SDK, `with_options()` replaces the whole `open_telemetry` option rather than merging it with the client's existing value. That option controls the SDK's OpenTelemetry tracing (beta), including `traces.content_mode`. The fix is to spread the client's current value into the new dictionary:

```python
client = anthropic.Anthropic(open_telemetry={"traces": {"content_mode": "content"}})
conversation = client.with_options(
    open_telemetry={**client.open_telemetry, "conversation_id": "conv_sky_0001"}
)
```

`client.open_telemetry` holds the tracing settings after constructor arguments and the `ANTHROPIC_OPEN_TELEMETRY*` environment variables merge, so the spread carries them forward. The conversation ID is exported in every content mode, `metadata_only` included, so she keeps user data out of it.